How often a reminder appears in a Messages API tool loop can affect whether it is followed. If an application adds a turn-scoped reminder (a system message with `clear_at: "next_user_message"`, in beta under the `mid-conversation-system-clear-at-2026-08-21` header) after every single tool result, one model in particular might disregard it. That model is Claude Sonnet 5.5, and the remedy there is to reduce the frequency of the reminders.